**A rollout plan with no schedule in it**

An engineer asks Claude Sonnet 5.6 to plan a rollout and gets steps without a timeline or waiting periods. The fix is in the prompt: ask for a timeline and name the people doing the job, for example, "Give me a timeline, assuming our engineering team does this work." Left unspecified, an estimate for an assigned task usually treats the model as the worker. Claude Sonnet 5.6 makes these rough estimates from its approximate writing speed, which it learns from a note that the Claude API places in the system prompt.